Once the metadata of an Agent Skill is written and the frontmatter is closed with `---`, the rest of the template is ordinary Markdown. It opens with a title line that you replace with the Skill's own title. The procedure Claude should follow comes next, written as clear steps, and concrete cases of the Skill in use come last. In the `SKILL.md` template, those three pieces sit at `# Your Skill Name`, `## Instructions` and `## Examples`:

```markdown
# Your Skill Name

## Instructions
[Clear, step-by-step guidance for Claude to follow]

## Examples
[Concrete examples of using this Skill]
```